Balances from a custodian and a portfolio platform may disagree simply because they were stated as of different times. When the size of the difference matches that timing gap, it is expected, and it doesn't count as a material conflict. Every figure is still presented next to its own as-of date. This treatment of timing differences as lag comes from `/pre-meeting`, the client review prep skill in Anthropic's Claude for Financial Advisors plugin.